A business that wants to know its calls, website clicks and direction requests from Google Business Profile can request those figures in Claude. Reports can also show views on Search and Maps, search keywords and reviews. These Google Business Profile reports are available through Windsor.ai for Social Media, a connector in the Claude marketplace.